A `Variant` in the hillclimb/v2 `state.json` (one version compared in an eval report) may carry a `metrics` map from metric id to number. The map is meant only for summary-only metrics. Any metric that also appears in `examples[].results` is ignored in this map, since the UI derives such values from the rows themselves.

```ts
metrics?: { [metric_id]: number }
```